The Message Batches API made its beta debut on October 8, 2024. As part of the Claude API, it processed large batches of queries asynchronously and charged 50 percent less for them. The beta period lasted until December 17, 2024, when the feature became usable without a beta header, still described as costing 50 percent of the standard API price.